**Comparison: Organization Owner and tenant admin views in Claude for Government**

As of Anthropic's Dec 17, 2026 changelog entry, two roles in Claude for Government can see usage and estimated spend. They look in different places and at different scopes.

| | Organization Owner | Tenant admin |
|---|---|---|
| Where to look | Breakdown tab | Analytics page in the tenant admin portal |
| What is shown | Usage and estimated spend by member, product, and model | Usage and estimated spend across their organizations |
| Related option | Download the figures as a CSV file | Create one tenant usage key |
| Condition | Organization Owner role | Tenant admin at an eligible customer |
| Status | Beta | Beta, for both the page and the key |

The Organization Owner's view is defined by how it splits the data. In the Breakdown tab, the Owner can read usage and estimated spend per member, per product, and per model, and can take the numbers away in CSV form. Members see no change as a result of the tab.

The tenant admin's view is defined by its reach. From the Analytics page of the tenant admin portal, a tenant admin sees usage and estimated spend over several organizations. The same role can also create a single tenant usage key, which reads analytics across the organizations belonging to that tenant. Both the Analytics page view and the key are limited to eligible customers, and both are in beta.